**Continuing after a restart without repeating finished agents**

Agents that had finished out of order used to be run again when their work was resumed in Claude Code, and version 2.1.353 (December 18, 2026) put an end to that. The same release let the work pick up on its own following a restart, in cloud sessions and Remote Control sessions. Both improvements belonged to workflows.